A junior sysadmin at a genomics startup inherits a Windows removal script and sees a line that promises a thorough cleanup. He is about to push it to every researcher's laptop.

```
claude-science uninstall --purge
```

He should stop and check the intent. For the now-closed Claude Science desktop app on Windows, this command removes the program and also permanently deletes the member's data and `%LOCALAPPDATA%\ClaudeScience`. The `--purge` flag belongs in a removal script only when deleting the member's work is the goal. If the aim is just to take the program off, `claude-science uninstall` without the flag removes the program and sandbox state while keeping the data directory. Which folder `--purge` deletes depends on the app version. Researchers should add their work to Claude at claude.ai/move-claude-science before any purge.